# How to get a Monday brief with the Claude for Small Business plugin

These steps assume that the Claude for Small Business plugin is installed and set up in Claude. They use `/monday-brief`, the plugin's skill for summarizing a business on one page that takes about a minute to scan.

**1. Open a place to work.** Use Cowork. If Cowork isn't visible to you, start a new conversation in Claude; the steps are the same.

**2. Send a prompt that names your tools.** This one starts the skill:

```
Help me build a Monday morning brief every week in Slack. Pull my cash position from QuickBooks, incoming settlements from PayPal, pipeline movement from HubSpot, and what's on my calendar this week. Tell me the three things that need my attention today.
```

**3. Let Claude read.** It goes through every connected tool: accounting for cash and receivables, the payment processor for the sales trend, the CRM for pipeline, the calendar for the week ahead, and email for anything urgent.

**4. Check the sections.** The brief has one section for each connected tool. A single connection produces a single section, and every tool you add fills in one more. The skill records which tools it read from, so you can confirm any figure in the system it came from.

**5. Read the ranked list.** Claude picks a short list of items to act on first and gives the reason each one was chosen.

**6. Schedule it.** The brief is ready every Monday morning if you put it on a schedule.